**I want one Python helper that registers encryption keys from different clouds with Claude Platform. What stays the same between providers and what changes?**

The method and two arguments are shared; only `provider_config` varies. For a customer-managed encryption key (CMEK), call the Admin API's `client.organization.external_keys.create()`, which does what **Add key** does in the Claude Console. Pass `display_name` as a friendly name, `geo="us"`, and a `provider_config` dictionary whose `type` is `"aws"`, `"gcp"`, or `"azure"`.

```python
import anthropic

client = anthropic.Anthropic()

def register(name, provider_config):
    return client.organization.external_keys.create(
        display_name=name,
        geo="us",
        provider_config=provider_config,
    )
```

The remaining dictionary fields depend on the provider: `kms_arn` for AWS, `key_name` for Google Cloud, and `vault_uri`, `key_name`, and `tenant_id` for Azure. Authenticate with an `org:admin` access token in `ANTHROPIC_AUTH_TOKEN`, leaving `ANTHROPIC_API_KEY` unset.